A résumé-coaching service already records each member's internal ID, country, signup date and plan. Its developer wants to pass these along when registering members with Anthropic, so that each member's Claude requests are attributed with some context.

A Claude Platform user profile, which lets Anthropic tell one end customer's requests apart from others', can hold such details. The body of `POST /v1/user_profiles` accepts an `external_user_details` object and a `metadata` object:

```json
{
  "external_user_details": {
    "entity_type": "individual",
    "country": "ES",
    "reference_id": "user-4821",
    "onboarded_at": "2026-03-15T10:00:00Z",
    "account_status": "active",
    "email_hash": "<hash>"
  },
  "metadata": {
    "plan": "pro"
  }
}
```

Here `<hash>` stands in for the hash value. The member's internal ID goes in `reference_id`, the signup time in `onboarded_at`, and the plan in `metadata`. All of these fields are optional. The response returns the profile with its `uprof_` ID, which contains none of the details sent.